**`meeting_digest` on Claude Meetings assistant activities**

`meeting_digest` is an optional string, possibly null, on the `meeting_assistant_started` and `meeting_assistant_stopped` activities that the Claude API's Compliance endpoint `GET /v1/compliance/activities` returns. It is a keyed hash of the meeting's code or ID. For a given code or ID, the value is the same on every record of the organization that carries it. The `meeting_assistant_started` record does not include the meeting link itself.